`403` or `429` responses in your edge or CDN logs that your MCP application never produced are a sign of why a Claude connector fails, especially if they line up with a Connect attempt. DNS can be entirely correct in this situation; the request from Anthropic is simply stopped before it arrives at your code. The layer responsible is something in front of the server: a CDN, a WAF (web application firewall), a bot-management rule, or a rate limiter.